**Is there an official Mojang tool on the Claude marketplace for turning my town into a Minecraft world? I saw something like that and assumed it came from Mojang.**

The plugin you probably saw is Real City Map Design for Minecraft, and Mojang did not make it. Its maker is Pagespool. The listing on the Claude marketplace says so plainly: "Not an official Minecraft product. Not approved by or associated with Mojang or Microsoft." As for what it does, the listing describes a simple exchange in which you name a town and receive a Minecraft world containing that town's real streets, houses and hills, so you can walk down your own street inside the game.